Priya is writing test fixtures for an MCP client's autocomplete dropdown. She needs one sample where the server has sent only part of its suggestions and another where it has found exactly one match.

Both are instances of `CompleteResult`, the object that a server returns for a `completion/complete` request in the Model Context Protocol 2026-07-28 schema. A partial answer carries three values, reports ten available in `total`, and sets `hasMore` to `true`:

```json
{"resultType": "complete", "completion": {"values": ["python", "pytorch", "pyside"], "total": 10, "hasMore": true}}
```

With a single match, `total` is 1 and `hasMore` is `false`, since nothing remains beyond the one value:

```json
{"resultType": "complete", "completion": {"values": ["flask"], "total": 1, "hasMore": false}}
```

Note that `resultType` is `"complete"` in both fixtures; the partial list is signalled by `total` and `hasMore`.